A nightly job at a game studio has an agent write patch notes to `/mnt/session/outputs/`. The job asks for the session's files the moment the agent stops, sometimes gets an empty list, and reports a failure. Running the same request a little later shows the notes.

Claude Managed Agents has a brief indexing lag, about 1-3 seconds, between the `session.status_idle` event and output files appearing in `files.list`. An empty first result calls for one or two retries. In the Python SDK:

```python
import time

for attempt in range(3):
    files = client.beta.files.list(
        scope_id=session.id,
        betas=["managed-agents-2026-04-01"],
    )
    if files.data:
        break
    time.sleep(2)
```

This loop makes one initial request and up to two retries. The two-second pause is this job's own choice, picked to sit within the lag.